The background reviewer is a feature of Anthropic's Claude Science that checks work before the user sees the results. It can look for claims that it is unable to trace to evidence and flag what it finds. The problems it flags include incorrect citations, untraceable numbers and figures that don't match the code underlying them.